"Client-side" and "server-side" describe how much a developer must build for an Anthropic-provided tool on the Claude API. For a client-side tool, Anthropic sets the name, the schema and Claude's usage pattern, and it provides reference implementations, but execution belongs to the developer's harness, the application code that handles Claude's tool calls. A server-side tool needs only a declaration in `tools`. After that it runs entirely on Anthropic infrastructure, and Claude handles the rest.